**A one-line question gets a one-line answer and no reasoning**

Asked for the capital of a country, a Claude model can reply straight away, and the Claude API response may contain only text. Nothing has necessarily gone wrong: Claude didn't need to think. This is the most probable explanation whenever a thinking block is absent, and the behavior comes from adaptive thinking, which skips thinking on directly answerable requests. If a request did need more reasoning, raise effort, though that doesn't guarantee a block.